Requests from a wedding-seating planner are rejected after its switch to Claude Sonnet 5.6, yet the developer can find nothing wrong in his own code. He sets no sampling options and no thinking options. The app does, however, call Claude through a third-party framework that hasn't been updated in months.

The framework is the place to look. Some frameworks and gateways adapt each request according to the model ID. One that doesn't recognize `claude-sonnet-5-6` might send settings that Claude Sonnet 5.6 rejects, even when the application never asked for them. On Claude Sonnet 5.6, a request can return a 400 error if it includes `temperature`, `top_p` or `top_k`, sets a thinking budget, or turns thinking off.

The fix is to move the framework, and any gateway that adapts requests the same way, to a release that recognizes the Claude Sonnet 5.6 ID.